The marketing coordinator at an advisory firm has a slide that reads, "Our dividend strategy will outperform, and your income will grow." He wants to keep the message without stating the future as settled.

In Anthropic's Claude for Financial Advisors plugin, the compliance skill's SEC checklist (rules as of July 2026) treats the word "will" followed by an outcome as a language red flag in client-facing content. Its own examples are "will outperform" and "will grow," and both appear on his slide.

The checklist names three phrasings it prefers instead: "designed to," "seeks to," and "historically has." He can rewrite the line to say that the strategy seeks to outperform or is designed to grow income, which describes an aim and not a certain result.